**Thinking plus tool use in a Claude Platform agent**

Thinking, the feature that lets Claude reason through a problem before it answers, can run together with tool use in one agent on Claude Platform. In this combination Claude reasons between tool calls and keeps that reasoning from one turn to the next. The application supports this by sending each assistant turn back exactly as it arrived, including `thinking` and `redacted_thinking` blocks. Anthropic's example "Build an agent that thinks across tool calls" shows the pattern with a small inventory agent.